`client.messages.stream` is the method that streams a response in the Claude API Ruby SDK. It accepts the usual message parameters, such as `model`, `max_tokens` and `messages`, and returns a stream object. That object carries helpers for reading the response, including `stream.text` for the text as it arrives and `stream.accumulated_message` for the finished message.

```ruby
stream = client.messages.stream(
  model: :"claude-opus-5-6",
  max_tokens: 64000,
  messages: [{ role: "user", content: "Write a haiku" }]
)
```

Here the model is given as the symbol `:"claude-opus-5-6"`.